Marisol runs a small catering business and keeps a notebook of passwords for the dozen apps she uses for menus, invoices and scheduling. She wants one less login to remember when she tries a new tool.

Signing in to other apps with Claude fits this need. The feature lets a person use their Claude account both to sign up for and to sign in to other apps. On an app that supports it, Marisol clicks "Sign in with Claude" or "Continue with Claude," reviews the approval page, and clicks "Authorize."

Two limits apply. The feature is in beta, and not every app offers it, so some of her tools will still need their own login. It also requires a Claude account. If Marisol doesn't have one yet, she can create it when she is asked to log in.